**Where to get the current path text for a Claude Tag rule**

*Quick one: the feed says a rule was updated, I diffed it against the prior event and it looks identical. Where do I see the actual paths?*

An edit to the wording of a path pattern or path prefix would look exactly like that, since comparing Claude Tag rule events in the Activity Feed doesn't reveal it. The current text lives on the object: read the domain entry if the rule is a domain entry, or read the credential if the rule covers the hosts and paths that get a Bundle credential.

Read-only credentials are the exception, because their paths appear only in claude.ai. The Claude Tag API is in beta and available to Claude Enterprise organizations only.